**Ways to ship MCP servers with a Claude Code plugin**

A Claude Code plugin's MCP server definitions can come from several places. They may sit in a JSON file such as `./mcp/servers.json`, which Claude Code treats as a map of servers. They may be packaged in an MCP bundle, either stored in the plugin or fetched from a URL. They may also be typed into the manifest as configs keyed by name. A plugin that needs more than one of these lists them in an array. All of these options are values of a single key in `plugin.json`, called `mcpServers`:

```json
{
  "mcpServers": ["./mcp/servers.json", "./bundle.mcpb"]
}
```